**Q: Can't I just tell my users to always paste the full file path when they use my MCP server? It seems simpler.**

Requiring full paths does solve the file-location problem, but it isn't user-friendly, since nobody wants to type out a complete path every time. The Model Context Protocol (MCP) offers roots as the friendlier option. Roots are the specific files and folders on the local machine that an MCP server has been granted access to. With them in place, a user can say "convert biking.mp4" using the name alone. Claude looks through the accessible directories, finds the full path automatically, and passes it to the tool that needs it.